When one upload request to the Claude Plugins API gets no reply, the files may or may not be on the server, and a check is needed before resending. Most `5xx` responses leave the same doubt. Nothing was stored if the status is `400`, `401`, `403` or `413`, which need their cause fixed, or `429`, which needs a wait of `retry-after` and a resend. SDK retries weaken these conclusions by sending several requests. The server error that confirms storage is `503` with `error_code: "registration_pending"`.